**`teammateMode`: `"auto"`**

`teammateMode` is the Claude Code setting that controls how agent team teammates are displayed. Until you change it, teammates run in-process, meaning inside your main terminal. With the value `"auto"` in `~/.claude/settings.json`, teammates open in split panes when Claude Code runs inside tmux or iTerm2, and run in-process in other terminals. Agent teams are experimental and must be enabled first.

```json
{
  "teammateMode": "auto"
}
```